Writing integration tests for a courier cooperative's admin tool, a developer assumed a simple rule: HTTP 200 leaves an access record and any error leaves none. The tests built on that rule keep failing.

For the Compliance API Security posture endpoint, `GET /v1/compliance/organizations/{organization_id}/security_posture`, success is not among the conditions. A request made with a key for the parent organization, or a key for a single organization on Claude Enterprise, records one `compliance_api_accessed` activity when all of these hold:

- It passes the key check.
- It passes the scope check (`read:compliance_org_data` or `read:org_audit`).
- It passes the version check on the `anthropic-version` header.
- It carries no query parameter.

The tests should be split along those lines. A request that meets all four conditions and then fails should expect one activity. A request missing `anthropic-version` or carrying a query parameter returns 400 and does not meet the conditions.